**Why "just send them" is not standing permission**

A reply sent under a business owner's name remains that owner's decision, however many earlier drafts they approved without edits. The single draft that turns out wrong is the very one they needed to review. For that reason, a remark such as "you can just send the easy ones" must not be taken as standing permission to stop presenting drafts. This reasoning appears in the gotchas file of speed-to-lead, a skill in Anthropic's Small Business plugin that offers no auto-send mode and gains none when an owner asks.